People opening the Claude Console for Claude Models on Google Cloud (Anthropic managed) are sometimes blocked by Google where a consent screen would otherwise appear, and they stay locked out until their Google Workspace or Cloud Identity administrator allows the app. Allowing it might also be needed when the administrator restricts Google services. To Google, the Console is a third-party app. Blocking can happen when a setting under **Security > Access and data control > API controls > Settings** in the Google Admin console isn't **Allow users to access any third-party apps**. That setting is **Unconfigured third-party apps**.